**Glossary of structural terms for Agent Skill authors**

These terms describe how to arrange an Agent Skill, a folder built around a `SKILL.md` file of metadata and instructions for Claude.

**Progressive disclosure pattern.** A layout in which `SKILL.md` points to other files that Claude reads only as the task demands. Anthropic names three: conditional details, domain-specific organization, and the high-level guide with references.

**Domain-specific organization.** The pattern for a single Skill that covers several subject areas. Anthropic's `bigquery-skill/` has a `reference/` folder with one file per area: campaigns and attribution in `marketing.md`, API usage and features in `product.md`, opportunities and pipeline in `sales.md`, and revenue and billing metrics in `finance.md`. A sales question needs only the sales schemas, so Claude skips the others. The result is low token usage and focused context.

**Table of contents.** A list of a file's sections placed at its top. Add one to any reference file longer than 100 lines. Claude sometimes previews a file with a partial read, and the list shows it the file's full scope even then. From there Claude can read everything or go straight to one section.

**Progress checklist.** A code block in `SKILL.md` that Claude copies into its response and marks off during the work. It suits particularly complex workflows, and it lets both Claude and the developer see how far a multistep task has come. One example begins like this:

```
Task Progress:
- [ ] Step 1: Analyze the form (run analyze_form.py)
- [ ] Step 2: Create field mapping (edit fields.json)
```